**Q: I keep seeing something called "AI Agents for GoHighLevel" in the Claude plugin marketplace. What does it actually do?**

It is a MakeBox plugin for working with the AI agents in GoHighLevel, whether they are chat, phone or studio agents. With it you can see what each of those agents does, write clear instructions for them, and set their hours, follow-ups and actions. You can also check the real answers the agents give. Activation has a condition attached: the plugin switches an agent on only after you say yes. The marketplace listing has an "Add to Claude" button for adding the plugin.